**Letting go of the left mouse button in Claude's browser toolset**

Once the left mouse button has been pressed and held with `left_mouse_down`, a custom drag in the Claude Messages API's browser toolset still needs its release. The release happens at a viewport coordinate, a point in the browser viewport measured in pixels. The tool responsible is named `left_mouse_up`, and the API describes its input with the type `BrowserLeftMouseUpInput`.